The visual density rule in Task 5 of the initiating-coverage skill (equity-research plugin, Anthropic's anthropics/financial-services repository) sets how text and graphics mix in the final report. It calls for 60-80% page density, with both text and visuals on every page and a chart every 200-300 words of text. Claude is told to avoid three layouts: a full page with only one chart, multiple pages of pure text, and charts grouped at the end of sections.